**We have CMEK on Claude Enterprise, so everything people type is under our key, including what goes into the project and member lookup boxes. Correct?**

No, those lookup boxes are an exception. On Claude Enterprise with a customer-managed encryption key (CMEK), search boxes that look up items such as projects, artifacts, or members by name send the typed terms in the request URL. Because the terms travel in the URL, they might be recorded in logs outside your key.

This is true both on the web and in the apps. If someone types part of a project's name to find it, that text might be logged outside your key, even though project attachments and artifact content in the **Artifacts** tab are encrypted with your key.